`/anthropic/v1/agents/{agent_id}` addresses a single agent in the beta Claude Managed Agents API for Amazon Bedrock, where `{agent_id}` stands for that agent's ID. A `GET` on the path retrieves the agent (Get Agent), and a `POST` on it updates the agent (Update Agent). Adding `/archive` to the path and sending a `POST` archives it (Archive Agent).

```
GET /anthropic/v1/agents/{agent_id}
POST /anthropic/v1/agents/{agent_id}
POST /anthropic/v1/agents/{agent_id}/archive
```